**Lab exercise: predict what each Streamlit line does in a Claude support chatbot (Python)**

Read this `app.py` from Anthropic's customer support agent guide, then answer before checking the key. Streamlit is the Python framework that draws the chat, and `ChatBot` is the class that wraps the Anthropic SDK calls.

```python
import streamlit as st
from chatbot import ChatBot
from config import TASK_SPECIFIC_INSTRUCTIONS


def main():
    st.title("Chat with Eva, Acme Insurance Company's Assistant🤖")

    if "messages" not in st.session_state:
        st.session_state.messages = [
            {"role": "user", "content": TASK_SPECIFIC_INSTRUCTIONS},
            {"role": "assistant", "content": "Understood"},
        ]

    chatbot = ChatBot(st.session_state)

    for message in st.session_state.messages[2:]:
        if isinstance(message["content"], str):
            with st.chat_message(message["role"]):
                st.markdown(message["content"])

    if user_msg := st.chat_input("Type your message here..."):
        st.chat_message("user").markdown(user_msg)

        with st.chat_message("assistant"):
            with st.spinner("Eva is thinking..."):
                response_placeholder = st.empty()
                full_response = chatbot.process_user_input(user_msg)
                response_placeholder.markdown(full_response)


if __name__ == "__main__":
    main()
```

**Tasks**

1. Give the command that starts the app.
2. Say what the `[2:]` slice conceals.
3. Explain when the two starting messages are written.
4. Identify the messages that the `isinstance` test skips.
5. Describe what the customer sees between sending a message and getting the answer.

**Answer key**

1. The terminal command is `streamlit run app.py`, and `main()` then sets up the chat interface.
2. The slice skips the user turn holding `TASK_SPECIFIC_INSTRUCTIONS` and the assistant turn that says `"Understood"`. Both stay in the list, but the customer never sees them.
3. They are written only if session state has no `"messages"` entry yet, so an existing conversation is left intact.
4. It skips any message whose content is not a string, which keeps tool use blocks off the screen. String content goes on to `st.chat_message` and `st.markdown`.
5. A spinner reads "Eva is thinking..." while `chatbot.process_user_input(user_msg)` runs. The returned text then fills the placeholder that `st.empty()` created.